A code-migration agent works through a large repository, and its conversation keeps growing with every file it reads. The developer also wants output shown live in a terminal. She assumes that either need would force her off the SDK's automatic tool loop.

The Claude SDK tool runner (beta), the helper that calls the API, executes tools and feeds back results, supports both streaming and compaction, which condenses a long conversation. One way to compact is server-side compaction. It has two parts: the request enables the beta `compact-2026-01-12`, and it includes a `compact_20260112` edit in `context_management`. With those in place the migration agent stays on the runner and streams its output. The alternative is compacting at a moment the code chooses, with `compact_before_next_turn()` or `compactBeforeNextTurn()`, and those methods use a different beta, `compact-2026-09-04`.